`progress.txt` is an example freeform notes file for a Claude task that runs over multiple sessions. It records what the session accomplished, what should happen next, and any reminders worth carrying forward. In the sample below, two lines cover completed work in session 3, one line names the next investigation, and the last line warns against removing tests.

```text
// Progress notes (progress.txt)
Session 3 progress:
- Fixed authentication token validation
- Updated user model to handle edge cases
- Next: investigate user_management test failures (test #2)
- Note: Do not remove tests as this could lead to missing functionality
```